If people are being asked to pick one of their Claude organizations during what should be a plain sign-in with Claude (beta), look at what the request contains. Requests such as those for Linked billing need an organization, whereas one limited to the sign-in scopes `openid`, `email`, `profile` and `offline_access`, with no `connection_type`, needs none and gets an approval page without that step. Any non-sign-in scope should therefore go, along with the three parameters that sign-in doesn't use: `connection_auth_target`, `user_profile_id` and `connection_type`.